**Q: I'm debugging a failed trace delivery. Am I right that `last_error` in `anthropic_telemetry_destinations` won't show me what my endpoint actually sent back?**

Yes, you're right. In the Anthropic Terraform provider, the `last_error` message under `items.delivery_health.traces` never contains the endpoint's response body. It also never contains a header value, a network address, or TLS details. What you get is a description of the most recent failed delivery, such as `TLS failure` or `HTTP error (status 503)`. To learn the likely cause of each error, consult Anthropic's OpenTelemetry export guide.